**Q: Which files does StockPilot's `supplier-selection` skill read to find candidate suppliers?**

It reads two CSV files. Under the skill, part of Anthropic's StockPilot workshop in anthropics/cwc-workshops, Claude first opens `/mnt/user/data/supplier_catalog.csv` and keeps only the rows that match the SKU, the code of the product being ordered. Each remaining row is a candidate and supplies `supplier_id`, `unit_price` and `min_order_qty`.

Next, Claude joins those rows with `/mnt/user/data/suppliers.csv`, matching on `supplier_id`. The join adds two more fields for each candidate: `lead_time_days` and `reliability`. Price and minimum order quantity thus come from the catalog file, while lead time and reliability come from the supplier file.